A release manager, Owen, plans to fail a build whenever a shell command run by Claude Code alters anything in the `vendor` directory. He intends to rely on the list of changed files that Claude Code passes to his script after each command.

That list is `tool_response.bashEditDiff`, delivered to `PostToolUse` hooks in Claude Code v2.1.269 or later when a Bash command changes files in a Git repository and recording is active. It is the wrong foundation for a gate. The list is best effort and in public beta: Claude Code can miss a change, include a file that another process changed at the same time, or stop at its size limits. The field shape may also change.

Owen can use `bashEditDiff` to point a reviewer at files worth reading, such as flagged paths under `vendor`, but he shouldn't use it to enforce a policy.